**Getting drafts that sound like their sender**

A general contractor writes short, informal emails, and he wants drafted replies to read the same way instead of rewriting them.

The Claude for Outlook add-in (Pro, Max, Team, and Enterprise plans, not Free) can write a style guide from his own mail. He starts it in one of two ways: he says yes when Claude asks during setup, or he selects "Learn my writing style" under Writing style in Settings and confirms. Claude then reads his recent sent mail once and writes the guide, so that drafts match his sentence length and formality register.

Claude does not read his sent mail to write the guide at any other time. It can still read sent messages for other tasks, such as drafting a reply. Drafts land unsent in Outlook's compose pane for him to review.